**Deciding whether a Claude API feature may carry PHI**

A developer in a HIPAA-ready organization should confirm coverage before protected health information (PHI) goes through any Claude API feature. Anthropic's feature eligibility table marks whether each feature in it is eligible. Coverage details, along with configuration and compliance requirements, appear in the HIPAA Implementation Guide. The PHI handling guidelines explain where particular features limit the placement of PHI. Official authority over what is covered belongs to one document, the organization's signed Business Associate Agreement (BAA).